Mythos Preview (`claude-mythos-preview`) is no longer the ID to hand out when a Claude API user says "mythos preview." The model is deprecated, its retirement date has not yet been announced, and Claude Mythos 5.2 is its successor. The phrase therefore maps to `claude-mythos-5-2`, an ID that only verified organizations can use. Other organizations use `claude-fable-5-2` in place of Mythos 5.2.